Tomás, a support team lead, is used to making words bold by wrapping them in two asterisks, and he wants to know which marks belong in a Slack message instead. The `draft-announcement` command of the partner-built Slack plugin, found in anthropics/knowledge-work-plugins, tells Claude to write announcements in mrkdwn, Slack's formatting syntax, and spells out three forms:

```
*bold*
_italic_
>
```

Single asterisks, `*bold*`, give emphasis, and the command explicitly rules out the double-asterisk `**bold**`. Underscores, `_italic_`, mark secondary emphasis. The `>` character sets off a callout. If Tomás asks for an announcement about new escalation hours, the hours could go between single asterisks, a side note between underscores, and a key reminder after `>`.